New to Claude Platform, the solo developer of a language-flashcard app wants her deck-building agent to keep an eye on how many tokens it has left. She hears that the capability must be "switched on" per request and does not know what that means.

The switch is a beta header. On Claude Platform, beta headers give access to experimental features and new model capabilities before they become part of the standard API. Task budgets, an advisory token allowance for a full agentic loop on select models, are one such feature, and their header is `task-budgets-2026-03-13`. In the Python SDK she uses the beta Messages client and passes it in `betas`, here with Claude Sonnet 5.6 on the Claude API:

```python
client = anthropic.Anthropic()

with client.beta.messages.stream(
    model="claude-sonnet-5-6",
    max_tokens=128000,
    output_config={"task_budget": {"type": "tokens", "total": 40000}},
    messages=[{"role": "user", "content": "Build a Portuguese kitchen-vocabulary deck."}],
    betas=["task-budgets-2026-03-13"],
) as stream:
    response = stream.get_final_message()
```